**Claude Managed Agents, Python: how do I keep the built-in tools but disable web access tools?**

Use the two fields on the built-in toolset entry, `agent_toolset_20260401`. The `default_config` field holds the permission policy for the toolset, and `configs` lists individual tools by name so you can switch them off:

```python
agent = client.beta.agents.create(
    name="Code Reviewer",
    model="claude-opus-5-6",
    tools=[
        {
            "type": "agent_toolset_20260401",
            "default_config": {"permission_policy": {"type": "auto"}},
            "configs": [
                {"name": "web_fetch", "enabled": False},
                {"name": "web_search", "enabled": False},
            ],
        },
    ],
)
```

That configuration turns off both `web_fetch` and `web_search`. With the `auto` policy, a tool call can pause for your approval, so your event loop needs to answer it. Answer `deny` when nobody is watching the run, and never answer `allow` to every paused call.